**I do security work and keep hearing about Claude Mythos 5.1. How do I get my hands on it?**

Access goes through verification of your organization. Claude Mythos 5.1 is offered only to organizations verified through one of Anthropic's verification programs, and the Cyber Verification Program is one example. There are two ways to request it. Your organization can apply to the program that covers its use case, or it can contact its account team at Anthropic, AWS, or Google Cloud.

As for what you would get, Claude Mythos 5.1 offers the same capabilities as Claude Fable 5.1 and shares that model's specifications and pricing. That means a 1M-token context window, 128K max output, and $10 / $50 per million input / output tokens.